**Requirements specification: guardrails for a Claude customer service agent**

**Scope.** Strengthening input and output guardrails is one of the common ways to improve a Claude support chatbot in complex scenarios, once standard prompt engineering and guardrail strategies are in place. Others include Retrieval Augmented Generation (RAG) for long context latency and tool use for real-time data. This specification covers guardrails, the controls that reduce the risks of misuse, out-of-scope queries and inappropriate responses.

**Baseline.** Anthropic's customer support agent guide, which builds its example on `claude-opus-5-6`, calls Claude inherently resilient to those scenarios. The requirements below are additional steps for a deployed bot.

**R1. Jailbreak mitigation.** The system uses methods such as harmlessness screens and input validation, so that users cannot exploit model vulnerabilities to produce inappropriate content.

**R2. Grounding.** Fact-checking mechanisms and citations tie each response to the provided information in order to reduce hallucination.

**R3. Policy alignment.** A cross-check verifies that the agent's responses agree with company policies and known facts.

**R4. Authority.** The agent makes no promise and enters no agreement unless it is authorized to do so. This keeps the chatbot out of contractual commitments.

**R5. Personal data.** Personally identifiable information (PII) is removed from responses. The exception is PII that is explicitly required and authorized, with both conditions met.

**R6. Brand focus.** A competitor mention filter keeps responses free of any competitor's products or services.

**R7. Consistency.** Claude keeps the same style and stays in character throughout a conversation, including long and complex ones.